**Briefing for a product manager: what Claude prompt caching allows in a developer-docs assistant**

The planned feature answers customers' questions about our software documentation through the Claude Messages API. Prompt caching, which lets the API resume from a stored prompt prefix, shapes what we can promise.

We can include the whole documentation set. Embedding entire documents and letting users ask questions is an established use, whether the material is documentation, a book, a paper or a podcast transcript. Long-form content, images included, can be incorporated without increasing response latency. An editor plugin could likewise keep relevant sections or a summarized version of the code base in the prompt to improve auto-complete and code base Q&A.

We can teach the answer format thoroughly. Developers commonly supply one or two examples. With caching, 20+ diverse examples of high-quality answers can perform even better, and extensive lists of instructions and procedures can sit beside them.

Answers will not change because of caching. It has no effect on output token generation, and a response is identical to the one produced without it.

One request from your brief needs adjusting: putting each customer's name and today's date at the top of the prompt. A cache hit demands that all text and images up to and including the block marked with `cache_control` be 100 percent identical, and a personalized opening would differ from request to request. Engineering will place the instructions, examples and documentation first and set the marker, known as the breakpoint, on the last of those unchanging blocks. The name, date and question follow it as a varying suffix and carry no marker.